**Attendee join and host start compared: the Zoom plugin's Android Meeting SDK pattern**

The partner-built Zoom plugin for Claude, published in Anthropic's `knowledge-work-plugins` repository, gives two flows for an Android app built on the Zoom Meeting SDK. One is for an attendee who joins a meeting and the other is for a host who starts one. Both begin on the backend, but what the backend prepares and what the app checks are different.

| Aspect | Join (attendee) | Start (host) |
|---|---|---|
| Backend's job | Creates a short-lived SDK signature/JWT | Resolves the host token (`ZAK`) and a role-aware signature |
| App's main action | Executes the join with a normalized meeting number plus passcode | Executes the start flow |
| Check named for the app | Verifies init callback success after initializing the SDK | Validates host privilege errors explicitly |
| Host-only features | None listed | Applied conditionally |

For the attendee, the order is fixed: the signature comes first, SDK initialization and its verification come second, and the join comes third. For the host, the backend supplies two things, the `ZAK` token and a signature that reflects the user's role, before the app begins its start flow.

Only the host flow has a step about features. Recording and management controls are the two examples of host-only features that the pattern names, and the app applies them conditionally, not unconditionally.

The word "normalized" in the attendee flow is tied to one of the pattern's guardrails, which says to normalize meeting identifiers as strings of digits. A meeting number is therefore passed as a string containing digits, not as a numeric value.